**Q: Can Anthropic's Design plugin help with interface wording? I always get stuck on error text.**

It can, through the `/ux-copy` command. In the Design plugin from anthropics/knowledge-work-plugins, `/ux-copy` writes or reviews UX copy, including microcopy, error messages, empty states and onboarding flows. You can state what you need right after the command:

```
/ux-copy error messages for payment flow
```

You get back context-appropriate copy along with tone guidance, alternatives and localization notes. Standalone, the command works from your description of the context. If you connect a knowledge base (the plugin's README gives Notion as its example), it adds brand voice guidelines to what the command can draw on.